**Q: What does Code session retention in Claude Desktop on 3P leave alone?**

The managed-configuration key `codeSessionRetentionDays` deletes Code sessions and conversations after a set number of idle days, and only in third-party mode. Several things stay, for example:

- sessions that are running or on screen
- sessions under another computer login or organization ID
- prompt history and shell snapshots
- SSH and WSL sessions, unless a setting adds them

The setting that adds SSH and WSL sessions is the boolean key `codeSessionRetentionIncludeSshAndWsl`, available since version 18.19841.0. These items are examples rather than a complete list. Pinned sessions are not protected, and they are deleted once they pass the idle period.